august Digital Twins, a connector in the Claude plugin marketplace, is built for product, marketing and research teams who need user insight at the speed of their work. Digital twins are august's models of a company's users, trained on that company's data. august's listing claims that teams can pressure-test messaging, validate a positioning shift, or get a read on a launch "in minutes instead of weeks".